**Four kinds of event in a driver's state report**

Say that since its last state report, your driver for the beta SDK browser toolset saw a tab open and a download event, blocked two navigations in its request hook, and dismissed one native dialog. It reports the tab and the download event, two refusal entries and one dismissal entry. A refusal is `anthropic.tools.browser.BetaNavigationRefused()` in Python and `{ type: "navigation_refused" }` in TypeScript. A dismissal is `anthropic.tools.browser.BetaDialogDismissed(kind=..., message=...)` or `{ type: "dialog_dismissed", kind, message }`. All of them belong in `state_changes`.